**How to merge an organization into a Claude parent organization**

A parent organization holds single sign-on (SSO) settings that several Claude or Claude Console organizations can share. Merge Organizations lets a Team or Enterprise organization invite another organization to join its parent. The option exists only on Claude (claude.ai), and Console organizations must wait for an invitation.

Check the four requirements first:

- The Team or Enterprise organization sending the proposal has verified domains in its parent.
- Every member of the invited organization has an email address on those verified domains.
- An Admin (for Console) or Owner (for Claude) of the invited organization approves the merge.
- The invited organization does not already belong to a different parent.

Send the proposal:

1. Under Merge Organizations, click "Invite".
2. Search for the organization, select it and click "Next".
3. Review the member count and click "Invite".

The invited organization's Admins/Owners receive an email titled "Parent Organization Update: New Member Organization Proposed". The proposal must be approved within 14 days.

Collect both approvals, since the merge completes only when both sides have acted:

1. For the invited organization, an Owner or Primary Owner accepts at claude.ai/settings/join-proposal.
2. For the parent, an Owner or Admin of an organization already under it approves from Organization settings > Organization and access > Pending Organizations, or through the link in the proposal email.

A single approval is enough when the person who initiated the merge is also an Admin/Owner in the invited organization.

A merged Console organization gets the Identity and access page in its Organization settings and can configure SSO and provisioning there.